A team automating its network setup might hope to load a set of IP ranges and then activate the allowlist from one script. Only the first half is possible through the Claude Admin API (beta). Activation, like deactivation, needs a person who manages the allowlist, an owner or admin for example. That person makes the change on the allowlist's settings page, found in the Claude Console or in claude.ai.